A site's `robots.txt`, a private address, or a domain filter set by your organization can each stop Claude Platform's web fetch tool from retrieving a page. The first two are restrictions on Anthropic's side, as is the block on URLs that seem to embed a credential you never supplied. The third belongs to domain filtering, the family of rules that also includes `allowed_domains` and `blocked_domains`. All of these blocks surface under one error code, `url_not_allowed`.